# Troubleshooting: a customer's Enterprise Frontier Safeguards status looks empty, stale, or incomplete

These entries are for platforms that offer Enterprise Frontier Safeguards (EFS) to customers on Claude Platform and read each customer's status from the `programs.efs` field of the user profile.

**Symptom: `programs.efs` is `null` for every customer.**
The code is probably listing user profiles. A list response returns that field as `null`, which appears as `None` in the Python and Rust SDKs, `nil` in Ruby, and `Optional.empty()` in Java. An empty value from a list says nothing about the customer. Fetch each profile with `GET /v1/user_profiles/{id}`.

**Symptom: the status changed, but `updated_at` is the same as before.**
This can happen in normal operation. A status change doesn't always move the profile's `updated_at` timestamp (`updatedAt` in Java and PHP, `UpdatedAt` in C# and Go). The timestamp can't tell you which customers need another look.

**Symptom: Anthropic just approved a customer, but not all features are `active`.**
For a customer that you marked for EFS, the four entries in `programs.efs.features` usually turn `active` within seconds of approval. It can take a few minutes, so retrieve the profile again shortly.

**Symptom: `programs.edc` doesn't match what you expect.**
That field reports a different program, Enterprise Data Controls, which a platform can't offer to its customers. It doesn't apply here. The EFS status is in `programs.efs`.